**My agent is already in Docker. Why would I add gVisor?**

*I run a Claude Agent SDK app inside a container. Isn't that already walled off from the host?*

Only partly. A standard container shares the host kernel, so every system call (syscall) made by Claude Code or your Agent SDK application goes directly to the kernel that runs the host. A vulnerability in that kernel could let code escape the container.

gVisor closes much of that gap. It intercepts system calls in userspace before they reach the host kernel, and it implements its own compatibility layer that handles most syscalls without involving the real kernel at all. Its isolation is rated excellent when it is set up correctly.